The Zapier connector for Claude has a "Social and ads" category among its one-off actions. Through it, Claude can publish to Facebook Pages, Instagram, LinkedIn, Pinterest, and Google Business Profile. The marketplace listing also places YouTube, Google Ads and Google Analytics in this category, naming them separately from the five publishing destinations.